**My project tag filter returns an empty report. The tag value is "Marketing" and I sent "marketing", but surely case is ignored?**

Case is not ignored. Tag values are case-sensitive in the Usage and Cost Analytics API (beta, header `analytics-usage-cost-2026-08-24`), so `marketing` won't match a stored value of `Marketing`. Send the value with the same capitalization that it was stored with.

If the case is right and you still get no rows, look at the tag key, meaning the tag's name as opposed to its value. When your organization hasn't created that key, filtering for a value on it matches nothing. You can compare the key with the tag's name on the tags page in claude.ai, at https://claude.ai/admin-settings/tags.